After a network renumbering, a university's course-help tool needs 300 campus blocks replaced with 300 new ones in the addresses allowed to reach Claude. The developer's single update was rejected as too large.

In Claude Platform's beta IP allowlist Admin API (header `admin-ip-allowlist-2026-10-22`), every added or removed range is one change, so this job is 600 changes against a cap of 450 per request. The developer reads the list, picks up to 450 changes toward the target, and sends the full list with them applied. The next write starts from that response, and the cycle repeats until the list matches.

Each intermediate list goes live, so the developer's own address must be in all of them, and new ranges go in before the ones they replace come out. If the list is already full at 1,000 ranges, unused ranges must first be removed or several merged into a broader one.